**Diagnosing a Claude Skill from Feedback**

"Skills are living documents," says Anthropic's *Complete Guide to Building Skills for Claude*, and it tells authors to plan on revising them as feedback arrives. It sorts the feedback into three groups.

| Problem | Signals |
|---|---|
| Undertriggering | The skill fails to load when it should; users turn it on manually; support questions come in about when to use it |
| Overtriggering | The skill loads for irrelevant queries; users disable it; people are confused about its purpose |
| Execution issues | Results are inconsistent; API calls fail; users have to make corrections |

The first two problems concern when a skill loads, which is what the guide's triggering tests examine. A triggering test checks that the skill loads for obvious tasks and for paraphrased versions of them, and that it stays out of unrelated topics. The guide's sample suite divides queries into a "Should trigger" list and a "Should NOT trigger" list. For its example ProjectHub skill, "I need to create a project in ProjectHub" is on the first list and "What's the weather in San Francisco?" is on the second.

The skill-creator skill, which helps build and improve skills, can assist with diagnosis. In a review it points out potential over- or under-triggering risks, flags vague descriptions, missing triggers and structural problems, and proposes test cases drawn from the skill's stated purpose.

When real use exposes a failure or an edge case, the guide recommends handing that example to skill-creator, for instance with this prompt:

```
Use the issues & solution identified in this chat to improve how the skill handles [specific edge case]
```